An auction house's ops dashboard reports twice as many login additions and removals for Claude's Slack integration as the engineers made. The developer wants to merge the duplicates without guessing from timestamps.

Adding or deleting a credential in a Claude Tag Bundle records two Activity Feed events: one for the credential and one for its rule, meaning the hosts and paths that get it. The credential's `id` links them:

| Event | Field with the credential's `id` |
| --- | --- |
| `ccr_agent_proxy_credential_created` | `credential_id` |
| `ccr_agent_proxy_rule_created` | `injected_credential_id` |
| `ccr_agent_proxy_credential_deleted` | `credential_id` |
| `ccr_agent_proxy_rule_deleted` | `cascade_trigger_credential_id` |

The last row holds only for a credential deleted with the Claude Tag API, which is a beta for Claude Enterprise organizations only. The feed records these events while the Compliance API is on.